**What a deployment command does when tests fail**

When tests fail during a deployment workflow, a Claude Code slash command can pause and hand the decision to the user. The choices in Anthropic's template are to fix the tests and retry, to skip the tests (marked NOT recommended), or to abort the deployment, and the command waits for an answer before continuing. Failure is detected by running the tests with Bash execution syntax and checking for a nonzero exit status:

```markdown
!`npm test`

if [ $? -ne 0 ]; then
```

Building goes ahead only after a successful test step. The plugin-dev command-development skill's advanced-workflows reference titles this design Graceful Failure.